Priya administers Claude for a logistics company. A developer merged a policy file into a repository last week and complains that automated approvals still don't run there. She wants to know whether someone blocked the feature for the whole company.

The Claude Compliance API activity feed, `GET /v1/compliance/activities`, answers this. She filters with `activity_types[]=claude_code_approvals_org_settings_updated` and reads the required boolean `enabled`. A value of `false` means Claude Approvals is blocked for the whole Claude organization, and a policy file merged afterward does not turn it on, which would explain the complaint. A value of `true` means the organization allows Claude Approvals, so it can run in repositories that have a policy file, unless it is turned off for that repository or for its GitHub organization. If she finds `true`, those two narrower settings are the next places to check.